**Q: A teammate told me Claude's Supabase connector can merge and rebase branches, not just create them. Is that true?**

Your teammate is right. The Supabase connector in the Claude marketplace manages development branches, and it lists six tools for doing so:

- `create_branch`
- `list_branches`
- `delete_branch`
- `merge_branch`
- `reset_branch`
- `rebase_branch`

Merging and rebasing are handled by `merge_branch` and `rebase_branch`. The other four tools cover creating a branch, listing branches, deleting one, and resetting one. The listing says development branches are managed through natural language commands, so you can ask Claude in plain words to rebase or merge a branch.